**Q: Hi, first time wiring up chat in the Zoom Video SDK for Web. How do I get incoming messages, and can I tell whether one went to the whole group?**

Register a handler for `chat-on-message`, which fires when a chat message is received. The `receiver` field answers the second question: it holds either an object with `userId` and `name` or the string `'everyone'`. A boolean `isPrivate` is included as well. The events reference in the partner-built Zoom plugin for Claude gives this shape:

```typescript
client.on('chat-on-message', (payload: {
  id: string;
  message: string;
  sender: { userId: number; name: string; avatar?: string };
  receiver: { userId: number; name: string } | 'everyone';
  timestamp: number;
  isPrivate: boolean;
}) => {});
```

Because `receiver` can be a string, check for `'everyone'` before reading `receiver.name`. The sender's `avatar` is optional and may be absent.